`ANTHROPIC_API_KEY`, `PINECONE_API_KEY` and `VOYAGE_API_KEY` are the three Python variables that hold credentials in the Claude Cookbook tutorial "Claude RAG agents with LangChain v1" (March 14, 2024). Each belongs to one service: Claude for the language model, Pinecone for retrieval, and Voyage AI for embeddings. All three keys are required, and the reader replaces the placeholders with real values:

```python
ANTHROPIC_API_KEY = "<YOUR_ANTHROPIC_API_KEY>"
PINECONE_API_KEY = "<YOUR_PINECONE_API_KEY>"
VOYAGE_API_KEY = "<YOUR_VOYAGE_API_KEY>"
```